Greg, a platform engineer at a game studio, wants to extend the network settings attached to a stored API key. He drafts a request holding only the addition and assumes it will be merged with what is already saved.

No merge takes place. In the Claude API (beta), Update a Credential (`POST /v1/vaults/{vault_id}/credentials/{credential_id}`) accepts an optional `networking` field inside `auth` for environment variable credentials, the vault credentials whose `auth.type` is `"environment_variable"`. That field carries the new networking scope, and it replaces the stored scope as a whole. Greg therefore has to send the complete scope he wants, with the parts he means to keep as well as the new part.

The `metadata` parameter of the same endpoint behaves differently: it is a patch, and keys omitted from it are preserved. That rule doesn't extend to `networking`.